**Adding a session to a project doesn't bring its earlier usage along**

On or after December 15, 2026 (UTC), whatever a session consumes before it joins a project remains in the rows with no project. Some sessions can likewise produce usage with no project, for instance Cowork sessions started on claude.ai and chats in Chat and Cowork unified (Cowork's features inside claude.ai chat). Usage from before that date is the exception and can be listed under a project. Reports in Claude Platform's beta Usage and Cost Analytics API (header `analytics-usage-cost-2026-08-24`) treat both kinds as unassigned usage.